**Q: We've piled up a lot of Developer API keys in our Claude Console organization. I figured keys were off limits to automation and could only be handled in the Console UI. True?**

That belief is wrong. Developer API keys are one of the things a program can manage through the Admin API in a Claude Console organization, next to members and workspaces.

Two types of key are involved, and they are easy to mix up. A Developer API key calls Claude, in one workspace or in several. A Console Admin API key manages the whole organization, and only admins create it. In your script, the Developer API keys are the objects being managed, while an admin credential (an Admin API key or token) is what you need to obtain first.